**Where does the cache marker go for computer use or browser use?**

*On the Claude API I normally cache tools by marking the last one in the array. With the computer use and browser use toolsets, should I mark the last member in `configs`?*

No. Put `cache_control` on the toolset entry itself, for either computer use or browser use. Add this field to that entry:

```json
"cache_control": { "type": "ephemeral" }
```

The breakpoint then lands after the toolset's definition. The API doesn't accept `cache_control` inside a member's `configs` entry, because a toolset's members load together as one definition. An `mcp_toolset` follows the same placement rule, with the marker on the toolset entry.